No amount of filtering shows the Anthropic-made add-on that a fundraising team at a wildlife charity asked for. The developer needs its identifier for a config file.

The Plugins API doesn't list plugins that Anthropic published. The ID is found instead through a Claude Tag Bundle, which gives Claude tools in Slack and loads plugins into its sessions. He picks a Bundle that should really run the plugin, such as the fundraising team's, and follows three steps:

1. Read the Bundle's plugins with the Claude Tag API and keep the `plugin_ids`.
2. Add the plugin to that Bundle in claude.ai.
3. Read the plugins again and find the ID that's new.

That `plugin_` ID works with other Bundles too, so one lookup serves the whole config file. The Claude Tag API is in beta and available to Claude Enterprise organizations only.